**Claude Code v2.1.287 and advisor rankings**

Claude Code v2.1.287 is the dividing line for how several advisor and main model pairings are ranked. Earlier versions showed the "less capable" note for a Sonnet 5.5 advisor paired with an Opus 4.7 or Opus 4.8 main model; Claude Code now accepts that pairing. The change also ran the other way. Versions before v2.1.287 attached some advisors that now produce the note, for example an Opus 4.8 advisor with a Sonnet 5.5 main model.